Quoting a standard that has lettered sub-parts follows a specific rule in the `k12-lesson-plan-creation` skill from anthropics/k12-teacher-skills: reproduce word for word the sub-part(s) the lesson addresses, and identify the parent by its code. Along with that exact wording and the `code`, Claude keeps one identifier from the chosen standard, since later Learning Commons Knowledge Graph calls cannot be made without it. That identifier is the `caseIdentifierUUID`.